# Requirements letter to our hosted login vendor

You host our authorization endpoint and login page. We are enabling sign-up with Claude for our connector, which requires that we control both. The feature is a Beta Service, so parameters and behavior can change. Please confirm that you can support the following.

**A Claude sign-in button on the login page.** It goes beside the existing options. Accounts created through Claude have no password with us, so their owners depend on this button when they return. We are separately planning for people who lose access to Claude.

**Routing by first match.** For each authorization request from Claude, evaluate these cases in order and stop at the first that fits:

1. The person is already logged in to our product. Send them to the permission screen, where they allow the client to access their account. We would like a setting that treats them as logged out instead, which is also permitted.
2. The request contains `idp_hint=claude`, which Claude adds when the person clicks **Continue with Claude**.
3. Neither applies. Show the login page.

**Two behaviors for the second case.** We want to choose between an immediate redirect to Claude's approval page and an optional page of ours shown first, in case we decide that people should see our site. In both modes, the parameter may be acted on only once for each saved request, so nobody is trapped in a redirect loop.

**Content of the optional page.** It has one button, labeled with any of the allowed phrases, and it shows our product name. Visitors might come from a plugin (a bundle of connectors and tools) published by someone else.